Is it necessary to edit a block's hash to use Claude API prompt caching from Ruby? No. The Anthropic Ruby SDK offers automatic placement, where the cache marker is put on whichever cacheable block comes last. A developer asks for this by moving the setting up a level and passing `cache_control:` as a top-level parameter of `messages.create`.

```ruby
client.messages.create(
  model: :"claude-opus-5-6",
  max_tokens: 16000,
  system_: [{ type: "text", text: long_system_prompt }],
  messages: [{ role: "user", content: "List the main topics" }],
  cache_control: { type: "ephemeral" }
)
```